**"IT said the plugin was deployed, so why don't I have it?"**

Priya, a marketing coordinator, heard that her company had rolled out a brand-voice plugin for Claude Desktop on 3P. She relaunched the app and found that it wasn't active, so she assumed the deployment had failed.

Nothing is broken. Her administrator copied the plugin into `org-plugins/`, the system-wide folder that Claude Desktop loads organization plugins from, and didn't set `installationPreference` in the plugin's manifest, `.claude-plugin/plugin.json`. The default value is `"available"`, which means that the plugin doesn't install automatically and users install it themselves. Writing the value out gives the same result:

```json
"installationPreference": "available"
```

Priya opens the **Plugins** page in Claude Desktop and installs the plugin, which is then available in the Claude tab. If the administrator later wants everyone to receive it without that step, the values `"auto_install"` and `"required"` install it automatically.